**A Microsoft Purview label is editable text (Inference hooks)**

A Microsoft Purview sensitivity label (MIP label) is nothing more than text stored in the file. Anyone with the ability to edit that file can alter the label or delete it. When Inference hooks sends a file frame to an AI security server, `sensitivity_labels` relays what the file says about itself, including any such edit. Inference hooks are available only to Claude Enterprise organizations, and file frames come from file checks, which are in beta.